**One of the agents in my multiagent Claude Managed Agents session seems to be piling up context. How would I check that without instrumenting anything?**

Use the Console session viewer (**Managed Agents** -> **Sessions**, for Developers and Admins). Press `d` to open the Inspector side panel and go to the **Threads** tab. It lists each thread's status and context size, and it draws a context-size chart for the current thread. You can switch threads from the same tab, so select the suspect one and read its chart.

The timeline minimap helps with orientation: in a multiagent session it gives every thread its own lane, so each thread's activity is shown separately.